**Our Google Cloud setup is all in Terraform. What would the Migration to AWS plugin actually do with it, start to finish?**

For a move from Google Cloud Platform (GCP) to Amazon Web Services, the Migration to AWS plugin in the Claude plugin marketplace does four things, according to its listing. It analyzes the GCP resources that your existing Terraform defines. It maps those resources to AWS equivalents using a re-platform strategy, for example Cloud Run to Fargate. It estimates costs with live AWS pricing data. Finally, it produces a detailed execution plan, and that plan includes risk mitigation and rollback strategies.